**Q: Do I have to pick between the newer model and fast mode? I'm on Claude Opus 5.5 now.**

Only where Claude Opus 5.6 lacks fast mode, the option requested with `speed: "fast"`. There, an application coming from Claude Opus 5.5 or Claude Opus 5 can either use Claude Opus 5.5 or send the request to Claude Opus 5.6 at standard speed. Keeping `speed: "fast"` on Claude Opus 5.6 in that situation returns an error.

Fast mode on Claude Opus 5.5:

```json
{
  "model": "claude-opus-5-5",
  "max_tokens": 4096,
  "speed": "fast",
  "messages": [{ "role": "user", "content": "..." }]
}
```

Standard speed on Claude Opus 5.6:

```json
{
  "model": "claude-opus-5-6",
  "max_tokens": 4096,
  "messages": [{ "role": "user", "content": "..." }]
}
```

The second request changes the model ID and leaves out `speed`.